Building an MCP (Model Context Protocol) server in Python raises several practical questions: how to set up the server, how to register tools, how to validate input with Pydantic, and how to handle errors. Anthropic answers them, and supplies complete working examples built on the MCP Python SDK, in a reference document of its mcp-builder skill. That document is titled "Python MCP Server Implementation Guide" and is stored in the anthropics/skills GitHub repository at the path `skills/mcp-builder/reference/python_mcp_server.md`.